# `"change"`, `"add"` and `"unlink"` file events (TypeScript Agent SDK)

Three strings, `"change"`, `"add"` and `"unlink"`, make up the complete set of values for the `event` field that accompanies a `file_path` in one TypeScript Agent SDK hook input. A comparison against any other word, such as `"delete"`, does not match the type. Both fields are always present on the `"FileChanged"` event, whose input type is `FileChangedHookInput`.

```typescript
function logUnlink(input: FileChangedHookInput) {
  if (input.event === "unlink") console.log(input.file_path);
}
```